The output checklist in the comps-analysis skill of Anthropic's financial-services repository includes one item on how formulas are built and another on color. Formulas in a comparable company analysis must reference cells, not hardcoded values. Visual formatting must follow the convention the skill writes as "blue = input, black = formula". Claude verifies both items before it delivers the spreadsheet.